**Q: My Claude Managed Agents config has `web_fetch` enabled, but every call errors since our admin changed something in the Console. I thought those organization toggles didn't touch agent sessions?**

They do apply. The organization's web search and web fetch settings on the Claude Console's Capabilities page (`https://platform.claude.com/settings/capabilities`) are in effect in Managed Agents sessions too. When an admin turns one of those tools off, calls to it return an error result to the agent, even though the tool is enabled in your `agent_toolset_20260401` configuration. The session itself doesn't end: the agent receives the error and the session continues. The same is true for `web_search`. Ask your admin to check whether web fetch was switched off on that page.